The optimal batch size for content moderation with Claude depends on an application's specific needs, and finding it might require some experimentation. A batch here is the group of user messages placed in one prompt and assessed in a single Claude API call. Making that group larger can lower costs. The same increase might also bring a slight decrease in quality, so both effects count when choosing how many messages to send together.